**I learn best from working code. Does the Zoom plugin for Claude point to an example project for the Video SDK on Linux, and where do I go to read more?**

It does. The Video SDK Linux reference in the Zoom plugin, which is part of Anthropic's knowledge-work-plugins repository, names the GitHub repository `zoom/videosdk-linux-raw-recording-sample` as its sample code, at https://github.com/zoom/videosdk-linux-raw-recording-sample.

For reading, the same reference gives two addresses. The official docs are at https://developers.zoom.us/docs/video-sdk/linux/, and the API reference is at https://marketplacefront.zoom.us/sdk/custom/linux/. These are on different hosts: developers.zoom.us carries the official docs, and marketplacefront.zoom.us carries the API reference. The plugin also lists the Zoom Dev Forum at https://devforum.zoom.us.